A one-time transfer lookup is a race guard that the Zoom plugin's Video SDK web troubleshooting guide (anthropics/knowledge-work-plugins) suggests considering for custom waiting room flows. The lookup runs once, when the customer joins the waiting session, and checks for a transfer to the main session. It guards against the race in which the command channel transfer message is sent before the customer is fully in the waiting session and is therefore missed. The guide offers it as an option to consider alongside keeping transfer state on the backend.